**A shell command that neither runs nor prompts**

Users in the Claude tab may notice that one of Claude's shell commands was not executed and that no approval question appeared. That outcome is what happens when the inference provider's review flags the command. The review applies to **Manual** mode sessions in Claude Desktop 19.39161.1 or later connected to Claude Platform on AWS, including deployments where `autoModeEnabled` is `false`.